**Pointing a Claude Tag connection at a Google Cloud pool**

To connect a Google Cloud identity in Claude Tag's federated agent access, an admin needs a provider that belongs to a workload identity pool, since workforce identity pools don't work. The provider is given by its complete resource name, with the project written as a number: `//iam.googleapis.com/projects/<number>/locations/global/workloadIdentityPools/<pool>/providers/<provider>`. That string goes in the field labeled **Workload identity provider**.